Working with webhooks on Claude Platform on AWS means matching each request to an AWS IAM action prefixed `aws-external-anthropic`. On the collection path `/v1/webhooks`, a `POST` needs `CreateWebhook` and a `GET` needs `ListWebhooks`. On the item path `/v1/webhooks/{id}`, a `GET` needs `GetWebhook`, a `POST` needs `UpdateWebhook`, and a `DELETE` needs `DeleteWebhook`. Regenerating a webhook's signing secret with `POST /v1/webhooks/{id}/regenerate_signing_secret` is authorized by a sixth action, `RotateWebhookSecret`.